Every month, a product counsel copies the team's finished AI reviews out of Google Drive and pastes them in one at a time. He would like that folder read without his help.

The ai-governance-legal plugin in Anthropic's claude-for-legal repository works without Drive: the user pastes policies and assessments directly. Connecting Drive, however, lets the plugin's policy-monitor skill crawl the folder of AI impact assessments (AIAs) automatically. The example guidance in the plugin's cold-start-interview skill gives two routes:

- **Claude Cowork:** Settings → Connectors → Add → Google Drive → sign in.
- **Claude Code:** add the Drive MCP to your config, or add it via `/mcp`.

The skill tells Claude to offer this kind of how-to for any connector that shows as not connected during setup.